Writing usage as prose and marking placeholders with plain angle brackets, such as `<name>`, keeps a skill readable by Cowork's YAML parser. Each habit avoids a known failure. The parser breaks when a description holds square brackets together with pipe characters. It also breaks on a placeholder made of a square-bracketed word wrapped in double asterisks for bold, particularly when that placeholder is inside a fenced code block. The warning about these two patterns is part of `skill_authoring.md`, the authoring reference in Anthropic's Small Business plugin.